# Lecture notes: what a temporary conversation store implies

Today's subject is Message Threads, a beta feature of the Messages API (header `message-threads-2026-08-12`). Adding `thread` to `POST /v1/messages` asks the server to hold the conversation, so later continue requests carry only new messages.

**1. Where the thread lives.** The API keeps it in memory and encrypts it under a server-managed key. It never reaches durable storage, and it is deleted at most 1 hour after it was last used. It expires sooner, 5 minutes after its last request.

**2. What follows for your client.** A thread is best-effort, so a continue request can fail with `thread_not_found`. Of the thread error codes, this one alone has HTTP status 404; the other four are 400s. The response gives no reason. You recover by sending the entire conversation, from the copy that your application keeps, in a new request with `"thread": {"type": "create"}`.

**3. Files.** The thread stores references to files. Consider a user who attaches a report in turn one and asks about it in turn twelve: a cleanup job must not remove that file in between. Keep available every file that the conversation uses.

**4. Eligibility.** Short in-memory storage does not make the feature ZDR (zero data retention) eligible; message threads are not. Your use of other ZDR eligible features is unaffected when you use threads. Two organization-level settings rule threads out: HIPAA readiness and Inference hooks. An organization with either one enabled is not supported.